**`CLAUDECODE=1` in Claude Code**

`CLAUDECODE=1` is set by every Claude Code version in the commands it runs through the Bash and PowerShell tools and in hook commands. A CLI that gates its `<claude-code-hint />` tag (the stderr line recommending an official-marketplace plugin) on this variable gets the widest reach. There is a side effect: IDE extensions also set `CLAUDECODE` in their integrated terminals, so a gate on it alone emits the tag when a person runs the CLI themselves in one of those terminals.